A filtering proxy in front of the Claude API leaves two options for an operator moving self-hosted Claude Managed Agents off release 0.16.0 or earlier. The first is to let through what the new release's model calls need: a header named `anthropic-beta` and a field named `thinking.block_binding`. The fallback, for a proxy whose rules you can't change that way, is turning off earlier thinking. Taking neither step means that calls from the upgraded server to the model can fail.